The Google Cloud bill is where charges appear for both ways of using Claude through a Google Cloud project. Claude charges billed as Agent Platform usage come from Claude Models on Google Cloud (Google managed). Claude charges billed through Google Cloud Marketplace come from the Anthropic-operated offering, Claude Models on Google Cloud (Anthropic managed).